A vendor of a Claude-powered menu-writing tool serves many restaurant groups. One group has no cloud staff, so the vendor's own engineer runs the storage deploy and assumes the customer identifier can be skipped because the vendor is the one typing.

It cannot. In the Enterprise Frontier Safeguards (EFS) CloudFormation template for Amazon S3 on Claude Platform, a bucket for one customer of a company that offers Claude to its own customers needs `UserProfileId`, whoever deploys. This ID starts with `uprof_`, and the company has it. It goes at the end of the deploy command:

```
--parameter-overrides OrganizationId=... BucketName=... RoleDigest=... UserProfileId=<user profile ID>
```

With a value, the roles accept only the calls Anthropic makes for that customer. Left empty, they accept calls for the whole organization named by `OrganizationId`, which can include the other restaurant groups. If the copy of the file already has a `UserProfileId` written in, the command passes that same value.